How many specialists can a car dealership's trade-in agent draw on? Its developer has 15 for direct hand-offs and 12 for batch jobs, and fears a shared cap. The `multiagent` block in Claude Managed Agents (beta, header `managed-agents-2026-04-01`) holds two separate lists, and each takes up to 20 agents: `subagents.predefined_agents` for delegation and `workflows.predefined_agents` for dynamic workflows, the programs that run many agents in the background. Both groups fit.

```json
{
  "multiagent": {
    "type": "multiagent_20261001",
    "workflows": {
      "type": "enabled",
      "predefined_agents": [{"type": "agent", "id": "agent_01Lm4cV8yQ2tNs7XbKdR5h"}]
    },
    "subagents": {"type": "enabled", "predefined_agents": [{"type": "self"}]}
  }
}
```

A `{"type": "self"}` entry lists the agent itself, works in either list, and reads back as its own `id` and `version`. Another agent that has `multiagent` set is accepted in neither list. This type isn't offered on Amazon Bedrock.